**Decision guide: should this Claude API workload run as a batch?**

Batch processing on the Claude API submits requests for asynchronous handling at a discount. Four questions settle whether a workload belongs there.

*Is anyone waiting for the answer?* If so, keep the call synchronous. Batch results arrive asynchronously within 24 hours, and that window is an expiry, not a service-level agreement. User-facing work does not fit.

*Does the job run unattended?* Evaluation runs, backfills and scheduled jobs are the natural candidates. For unattended agent work of this kind, batching is the second-largest free cost lever, behind only prompt caching. A free lever is one that lowers the bill without lowering output quality.

*Does the job already use prompt caching?* Keep it. The batch discount is 50% off every token in the request, and that includes cache reads and cache writes, so the two discounts stack.

*Does the job need tools partway through?* Batch requests are single-shot, which means there is no tool loop in the middle of a batch. A loop can sometimes be flattened into one batchable request by fetching its inputs up front and including them in that request. Validate a flattened version against your evaluation before adopting it.

One case is ruled out regardless of the answers: batch processing is not available for Managed Agents sessions, so work that runs in those sessions cannot take the batch discount.